"Tunnel credentials" is the collective term for four items in a Claude Enterprise MCP (Model Context Protocol) tunnel. The connect token lets the tunnel client open connections to Anthropic. The setup token lets the setup component add a certificate authority (CA) to the tunnel. The CA signs the server certificate, and the server certificate belongs to the proxy. Tokens and certificates expire, so operators need to keep track of their expiry dates.